An application on the Zoom Video SDK for Windows can check two conditions related to sharing: whether another participant is already sharing, through `isOtherSharing()`, and whether sharing is locked, through `isShareLocked()`. Each answer is a `bool`. The lock is set with `lockShare(lock)`. Content is shared either as a whole monitor with `startShareScreen(monitorId)` or as a single window with `startShareWindow(hwnd)`, and `stopShare()` brings sharing to an end. In the Zoom plugin's Windows API reference, these methods are listed under `IZoomVideoSDKShareHelper`.

```cpp
bool busy = share->isOtherSharing();
bool locked = share->isShareLocked();
ZoomVideoSDKErrors err = share->lockShare(lock);
```